**A regular expression that grew too long**

To let Claude read only certain recipe categories, a cookbook publisher's developer joins every category name, many of them accented, into one expression with `|`. The save is rejected with a bare `400`, although the expression has fewer than 1,024 characters.

The expression is a path pattern: an RE2 regular expression in the `path_patterns` list of a Claude Tag domain entry, which allows or blocks requests for a Bundle. In the Claude Tag API (beta, for Claude Enterprise organizations only), every pattern must be 1 to 1,024 bytes long. The unit is bytes, and accented letters can take more than one. An empty or oversized pattern returns `400` with no error code.

Splitting solves it. A request has to fit only one item in the list, and the list holds up to 100 patterns, such as `^/desserts/` and `^/soups/`.